**Q: If I narrow the join to one month, won't I lose every older record, including open commitments from before that month?**

You won't, because the data-consolidate skill in Claude for Manufacturing applies the date window by entity rather than to every row alike. Narrowing scopes activity records only. Open commitments are kept according to their status, and reference history is kept by a lookback period, since those are exactly the records that later skills in the plugin need. The three kinds and the lookback are defined in the skill's `reference/join-keys.md`, under *Date windows by entity*. The report states, tab by tab, which kind each one was scoped as.